**MCP Working Groups and Interest Groups do such different things. Why are they governed by one proposal?**

Their purposes differ, but their operational needs overlap. Working Groups (WGs) produce deliverables such as SEPs and code, while Interest Groups (IGs) facilitate discussion. Both need leadership, meeting requirements, communication channels and escalation paths, so SEP-2149 (MCP Group Governance and Charter Template, created 2025-01-15, status Final) puts them in a single framework for consistency.

A shared framework does not mean identical obligations. It spells out three areas where IGs have lighter requirements: they have no formal decision authority, no deliverables tracking and no quarterly reporting.